**Mapping table: from agent log events to hillclimb `Turn` entries**

The built-in adapter of the hillclimb eval report (Claude API skill, state schema v2) loads `traces/<id>.json` directly as a `Turn[]` list. Whatever a harness logs during a case therefore has to be written in that shape. The table gives the destination for each kind of event.

| Logged event | `role` | Where the data goes |
|---|---|---|
| System prompt | `"system"` | `content`, as markdown |
| User message | `"user"` | `content`, as markdown |
| Model reply | `"assistant"` | `content`, as markdown |
| Extended thinking | same assistant turn | optional `thinking` string, collapsible in the report |
| Tool invocation | `"tool_call"` | arguments pretty-printed into `content`, tool name in `name` |
| Tool output | `"tool_result"` | result pretty-printed into `content` |
| File written or plot generated | the turn where it was produced or consumed | optional `attachments` array, rendered below that turn's content |

A call and its result never share an entry: each call is one `{role: "tool_call", name, content}` object and each result is one `{role: "tool_result", content}` object.

```json
[
  {"role": "user", "content": "Plan a **two-stop** delivery route."},
  {"role": "tool_call", "name": "draw_route", "content": "{\n  \"stops\": 2\n}"},
  {"role": "tool_result", "content": "{\n  \"km\": 14\n}",
   "attachments": [{"kind": "svg", "ref": "out/route.svg", "alt": "Route map"}]},
  {"role": "assistant", "thinking": "The route is 14 km; report it.",
   "content": "The route covers **14 km**."}
]
```

Here `draw_route` is the harness's own tool. Its arguments and its result are both strings in `content`, and the map appears under the result that produced it.